Quarterly or annual performance reports for clients are one of the jobs covered by the Meeting Prep Agent plugin in the Claude marketplace. Such a report is client-facing, and per the listing it presents portfolio returns, breakdowns of allocation and commentary on the market. The words "client report" are one trigger phrase, meaning wording that brings the relevant component into use. That component is named client-report.